Dana runs a scheduling assistant for a chain of car repair shops and is filling in an internal reliability review. One field asks what availability her AI provider aims for. Her company has a contract, signed earlier, for prioritized Claude API capacity.

The figure she needs belongs to Priority Tier: it targets 99.5 percent uptime, backed by prioritized computational resources. The API handles Priority Tier requests ahead of all others, which helps minimize "server overloaded" errors even at peak times. Dana should enter 99.5 percent as a target.

Her review needs two qualifications. Requests beyond the committed capacity run at standard tier, which has best-effort availability. Service tiers are also legacy: Priority Tier is open only to organizations with an existing commitment, through their contract end date, and new commitments cannot be purchased.